By default, Claude Desktop on 3P waits at most 120 seconds for a local MCP server to start up and list its tools. An administrator whose server needs a longer or shorter window changes it in that server's `stdio` entry in the `managedMcpServers` key. The setting is `startupTimeoutSec`, an integer counted in seconds.

```json
"startupTimeoutSec": 180
```